Numerous Individual Education Plans (IEPs) to complete in two weeks was the workload that one teacher faced after her colleague quit. By her own account, an AI tool kept her from quitting as well. She shared this at a conference with Adeel Khan, founder of the K-12 company that makes the tool, and Anthropic's customer case study retells it. The tool she credited was MagicSchool's IEP generator.